**How to compact a Claude Haiku 5.5 conversation on Google Cloud or Microsoft Foundry**

These steps ask Claude Haiku 5.5 for a conversation summary at a point that your application chooses, using on-demand compaction.

**Step 1: confirm the platform.** Claude Haiku 5.5 has the beta through the Messages API on Claude Models on Google Cloud (Anthropic managed), Claude Models on Google Cloud (Google managed), Microsoft Foundry (hosted on Anthropic) and Microsoft Foundry (hosted on Azure). The first three of these have a common availability entry, with the same API, Beta status and models. The Azure-hosted offering is listed separately, so recheck it before swapping in another model.

**Step 2: opt in.** Beta headers open up experimental features and new model capabilities ahead of their arrival in the standard API. On-demand compaction is still at that stage, and the header it requires is `compact-2026-09-04`.

**Step 3: request the summary.** Send the conversation as it stands, with the system prompt and tools that the rest of the conversation uses, and add this parameter to the request:

```json
"compaction": {"type": "summarize"}
```

Leave `context_management` off this request, since it can't be sent together with `compaction`.

**Step 4: continue from the block.** The response holds a single `compaction` block with readable summary text and a signature. Remove the summarized messages, put the block first in `messages` exactly as it came, and add the next user turn after it.

**Step 5: keep the header.** Each later request that includes the signed block needs `compact-2026-09-04` too.